**What's the difference between a skill and an MCP connector in a Claude plugin, and can I use both in chat?**

A skill is a set of instructions Claude follows when a task matches it, such as your team's process for a weekly report. An MCP connector gives Claude access to an external tool or data source, and you add or connect each one under **Connectors** on the plugin's page.

Skills and MCP connectors, along with a plugin's commands, work in chat, Cowork, and Claude Code. One exception applies: a local connector, which runs a program on a machine instead of reaching a service over the internet, doesn't work in chat. It works in Claude Code and in Cowork sessions on your computer in the desktop app.